`--remove-session-state` affects whether a Claude Code self-hosted runner keeps a failed session's debug log. Each session's child process writes its own debug log, and on failure the runner surfaces the tail of that log alongside the session in claude.ai/code. Unless you started the runner with this flag, it also keeps the failed session's log on disk and prints the path in the runner log. Self-hosted environments are in public beta on Team and Enterprise plans.